**When should my spawn tool send back its response?**

*The tool my Claude Fable 5.1 coding agent uses to kick off a subagent currently returns once the subagent has finished, with the output as its result. Is that fine?*

That design holds the lead agent, the delegating model, in place for the subagent's whole run. To let Claude Fable 5.1 delegate without blocking, make the launching tool return immediately, before the subagent's work is done. The lead can then move on to something else. Because the output is no longer part of that tool's response, it travels separately: your harness hands it to the lead in a later `user` message after the subagent completes.